**How to start with Claude Tag in a healthcare organization**

Claude Tag (beta) brings Claude into Slack as a teammate that responds when someone mentions @Claude. Anthropic's article "How healthcare organizations use Claude Tag," published September 14, 2026, noted that the product was not yet covered by Anthropic's Business Associate Agreement, and that healthcare organizations were using it in channels and with connectors that never touch protected health information (PHI). The article recommends this sequence:

1. Review the Claude Tag best practices for healthcare organizations.
2. Start with one channel. Turn Claude Tag on for an alert channel or a support-engineering channel.
3. Connect GitHub.
4. Let the team work with Claude Tag for two weeks.
5. After those two weeks, widen the allowlist, meaning the set of approved channels where Claude Tag is enabled.

A narrow start matches what the three profiled companies did. According to Anthropic, Insight Health, Tennr, and Medallion all began in engineering, product, ops, or recruiting channels, with one or two connectors. They worked in open threads rather than direct messages (DMs), so that the whole team could review the work and pick up context.

Medallion shows one way to choose a PHI-free workstream. There, Claude Tag works at the policy level: engineers ask it about payer rules and process, and individual patients or providers are not the subject of the questions.